Home directories on Tomasz's Linux research servers can't run programs, so Claude Desktop's default of running its programs from there won't work. As the systems administrator, he needs his own copy of the remote server, also called the SSH helper, which Claude Desktop runs on the host for SSH remote sessions.

He works in an empty folder on a Linux machine that has `curl`, `gpg`, `zstd` and `jq` and reaches `downloads.claude.ai`. `HELPER` is the `SSH helper version` from the Claude Desktop release notes for the release his devices will run, and `HELPER_BUILD` is the build:

```bash
HELPER="<SSH helper version>"
HELPER_BUILD=linux-amd64   # linux-arm64 where uname -m prints aarch64
curl -fsSL -o helper-manifest.json "https://downloads.claude.ai/claude-ssh-releases/$HELPER/manifest.json"
curl -fsSL -o claude-ssh.zst "https://downloads.claude.ai/claude-ssh-releases/$HELPER/$HELPER_BUILD/claude-ssh.zst"
zstd -d claude-ssh.zst -o server
```

The archive unpacks to a file named `server`. Tomasz also downloads Claude Code, then compares the files with their manifests before installing them.